Access to token counts and access to dollar figures are separate permissions on Claude Models on Google Cloud (Anthropic managed). The beta Usage and Cost Analytics endpoints are served there at the organization-level base URL, and each checks for its own grant. A caller that reads token and request counts from `/usage` needs `usageAnalytics.list`. One that reads USD cost from `/cost` needs `costAnalytics.list`, and a tool that shows both needs the pair.